**Q: I'm brand new to all of this and a bit overwhelmed. Which Claude Academy courses are the starting point, and how much time should I set aside?**

Look at the group called "Start your journey". It holds five courses:

- Claude 101: 13 lessons, 2.5 hr
- Claude Code 101: 12 lessons, 1.5 hr
- Introduction to Claude Cowork: 14 lessons, 2.5 hr
- Introduction to Claude Tag: 11 lessons, 2.5 hr
- Claude Platform 101: 13 lessons, 1.5 hr

All five include 1 quiz and offer a completion badge. If time is tight, the two shortest in this group are Claude Code 101 and Claude Platform 101, at 1.5 hr apiece. The other three are listed at 2.5 hr each.